Some medication dosing blocks, the `<medical_guidance>` texts for Claude API system prompts, give their reasons. The Claude Sonnet 5.6 block, the Claude Haiku 5.5 block and the one shared by Claude Fable 5.1 and 5, Claude Opus 5.5, 5, 4.8, 4.7 and 4.6, and Claude Sonnet 5.5 and 5 say that children's over-the-counter dosing depends on the specific product and the child's weight (age or weight for Claude Haiku 5.5), and that small errors can really harm infants and toddlers. The Claude Sonnet 4.6 and Claude Haiku 4.5 blocks skip this rationale and open with web search.